Dele, who owns a small print shop, has sent Claude his Profit and Loss report, his Account Transactions report and his bank statement, because his Zoho Books account isn't connected. He wonders how anyone will know how many bank lines he still hasn't coded.

That number is the uncategorised count, which the month-end-prep skill in Anthropic's small-business plugin treats as the "needs attention" signal for a Zoho Books ledger. With a live connection it arrives as `uncategorized_transactions` from `list_bank_accounts`. Without one, it comes from the Banking screen in Zoho Books.

The skill's Zoho Books reference gives Claude two options. It can ask for the count as a fourth item alongside the three exports, or it can say in the close packet that the count was not available.